**Bug report: token rotation picks the wrong resource on a Claude Managed Agents session (PHP)**

*Context.* A helper replaces the GitHub token of a repository mounted on an existing Claude Managed Agents session (beta API, Anthropic PHP SDK). A resource is an item attached to a session, such as a file, a repository or a memory store.

*The code in question.*

```php
$listed = $client->beta->sessions->resources->list($session->id);
$repoResourceId = $listed->data[0]->id;
```

*Cause.* The resource ID does come from the `data` array that `resources->list` returns, but index 0 is right only when the first entry is the repository. Entries of type `memory_store` have no id at all, so a session whose list begins with one gives the helper nothing to use. The index also covers just one entry, and our newer sessions mount two repositories: `https://github.com/org/frontend` at `/workspace/frontend` and `https://github.com/org/backend` at `/workspace/backend`. Each of those `github_repository` entries has its own `authorization_token` field, although we put the same token value in both, which is allowed.

*Fix.* Walk the list, select by type, and update each repository:

```php
$listed = $client->beta->sessions->resources->list($session->id);
foreach ($listed->data as $entry) {
    if ($entry->type !== 'github_repository') continue;
    $client->beta->sessions->resources->update(
        $entry->id,
        sessionID: $session->id,
        authorizationToken: 'ghp_your_new_github_token',
    );
}
```

*Notes for the reviewer.* In `resources->update`, the resource ID is the positional first argument and the session ID is passed by name. The token is spelled `authorizationToken` here because named method arguments in these PHP calls are camelCase, like `sessionID`. The same value was written `authorization_token` when the session was created, since keys inside the plain `resources` array are snake_case, like `mount_path`.